**Which context-management code should I audit before moving a long-running agent to Claude Opus 5.5?**

Claude Opus 5.5 and later have preserved thinking, where the Claude API requires the conversation before a replayed `thinking` block to match what produced it. Audit every path that shortens, summarizes, reorders or rewrites messages already sent:

- sliding windows and keep-last-N
- client-side summaries
- "micro-compaction" of old tool results
- media caps
- context-length recovery after an error

For summary paths, note whether any turns are replayed verbatim after the summary, because that decides which fix recipe applies. The check compares the conversation as you sent it, so the API's own threshold compaction and context editing never count as edits.